Feature flags matter in both install commands when Rust code targets Claude Models on Google Cloud (Anthropic managed). The `tokio` crate is added with `macros` and `rt-multi-thread`, and the `anthropic` crate is added with `google-cloud`:

```bash
cargo add tokio --features macros,rt-multi-thread
cargo add anthropic --features google-cloud
```

The feature name is written with a hyphen, while the Rust path to the client uses an underscore. That client, currently in beta, is `google_cloud::Client`.